Scripts from a bakery's inventory system were written on an ARM laptop, and the owner's developer wants Claude to run and adjust them. She needs to know which interpreter and operating system they will meet, so that she can write accurate instructions into the system prompt.

The Claude API's code execution tool runs Bash commands and file operations in a secure container built specifically for code execution, with a higher focus on Python. Its runtime environment is:

- Python version: 3.11
- Operating system: Linux-based container
- Architecture: x86_64 (AMD64)

Her prompt can therefore tell Claude to write for Python 3.11 and use Linux shell commands, and any compiled helper she built for ARM doesn't match the container's x86_64 architecture. Turning the tool on takes one entry in `tools`, with no additional parameters:

```json
{
  "type": "code_execution_20250825",
  "name": "code_execution"
}
```